`case "agent.message":` is the branch of a Python `match event.type:` statement that prints an agent's reply from a Claude Managed Agents stream (beta). The event's `content` holds blocks, so the branch loops over them and prints `block.text` for those whose `type` is `"text"`. A second branch, `case "session.status_idle":`, leaves the loop. Here `stream` is an event stream already opened with `client.beta.sessions.events.stream(session.id)`.

```python
for event in stream:
    match event.type:
        case "agent.message":
            for block in event.content:
                if block.type == "text":
                    print(block.text, end="")
        case "session.status_idle":
            break
```